A `failed` result for an async tool call on the Claude Messages API is only a notice to Claude that the call has ended. Async calls are those first answered with `status: "running"` while the application runs the work, such as a test run or a build. Marking the call `failed` has no effect on that work. The application has to stop the test run, build or job in its own code.